When a firm needs to enter a bill, an expense, a payment, a deposit, a transfer or an adjusting journal entry in a client's QuickBooks books, it can have that recorded from Claude. Invoices and estimates can be created, updated, sent or duplicated the same way, and recurring invoices can be set up. These entry and invoicing abilities belong to the Intuit Accountant Suite connector.